**Q: Can Claude Code repeat a check every few minutes by itself? And if it can, how do I make scheduled jobs stop?**

It can. Claude Code 2.1.71 added the `/loop` command, which runs a prompt or a slash command on a recurring interval. For example:

```
/loop 5m check the deploy
```

Version 2.1.71 also added cron scheduling tools for recurring prompts within a session. For stopping scheduled work, Claude Code 2.1.72 introduced the `CLAUDE_CODE_DISABLE_CRON` environment variable, which immediately stops scheduled cron jobs mid-session. Scheduling came first in 2.1.71, and the off switch for cron jobs followed one release later.